**I advise undergraduates, and before I recommend a course I like to know what problem it is really trying to solve. What's the core question behind AI Fluency for students?**

The Claude Academy course AI Fluency for students frames it as the fundamental question that students face: "how can I use AI to genuinely enhance my learning and career success without compromising my own growth and integrity?" The question has two halves, a benefit to learning and career and a limit that protects the student's growth and integrity. The course works on it through the 4D Framework (Delegation, Description, Discernment, and Diligence) and through practical applications in academic work and career planning.